Hiro's Claude Code plugin command already shows the user two questions, but he is stuck on the next part: once the replies come back, how does the command tell which reply belongs to which question?

The plugin-dev example command `create-settings-command.md`, from Anthropic's claude-plugins-official repository, handles this in its second step, "Parse Answers". It reads the result of the AskUserQuestion tool by each question's index, written as a string key and starting at "0":

```
answers["0"]: enabled (Yes/No)
answers["1"]: mode (Strict/Standard/Lenient)
```

The first key matches the first question asked, "Enable plugin for this project?", and the second matches "Validation mode?". The keys are in quotes because they are strings. These two values then fill in the `.claude/my-plugin.local.md` settings file.